**What payload does the External Storage activate call expect? Python SDK, scripting our EFS setup.**

None. The request has no body, and you pass only the External Storage ID. In the Admin API, an External Storage is Anthropic's record of your Amazon S3 bucket for Enterprise Frontier Safeguards (EFS, beta) customer-owned storage.

```python
import anthropic

client = anthropic.Anthropic()

storage = client.beta.organization.external_storage.activate(
    "estrg_01SDCCSbTxrXDpWc1phhtcfK"
)

print(f"status: {storage.status.type}")
```

While the request runs, Anthropic checks the bucket, its KMS key, and the roles for Sealed Safety Data. Read the outcome from `storage.status.type`. When every check passes, the status becomes `available`, which means the bucket is ready to attach to a workspace.